Nine GiB of memory, which is 8 GiB plus 1 GiB, is the amount some self-hosted Claude Managed Agents servers should get alongside their 4 vCPUs. This applies where runs of dynamic workflows, the beta feature in which an agent's script launches many agents, frequently come near the 128 simultaneous workflow agents that the default `scheduler.max_concurrent_turns` allows per server. The extra gibibyte is for deployments that use the Files API.